A solo developer's gardening advice bot on `claude-sonnet-5-5` logs responses from the Claude API and nothing else. One response lists a `prefix_binding_mismatch` entry in `input_transformations`, meaning that something before a thinking block changed after Claude produced it. With no stored requests, there is nothing to compare.

The API can sometimes point to the difference itself. The developer sends that request again with the beta header `anthropic-beta: thinking-binding-controls-2026-08-01` and this setting:

```json
{
  "thinking": {
    "type": "adaptive",
    "block_binding": {
      "prefix_mismatch_behavior": "error"
    }
  }
}
```

With `"error"`, the failed prefix check of preserved thinking returns a 400 error. Its message may add a sentence saying what differs, such as `system`, `tools`, or the first message that changed. That sentence isn't always present. Its wording can also change, so it suits a person reading it and shouldn't be matched in code.